Six steps lead from a Zoom integration idea to a finished plan. The user flow and success criteria are captured at the start, after which the right Zoom surface and supporting services are picked. Auth requirements, scopes, and account assumptions come next, followed by a division of the implementation into phases and an early warning about hard risks. The sequence closes on the smallest deliverable able to prove the architecture. This is the workflow written for Claude in plan-zoom-integration, a skill of the partner-built Zoom plugin in Anthropic's knowledge-work-plugins GitHub repository.